**Q: Our support bot caches a huge system prompt and chats that run for hours. Is fallback credit aimed at apps like ours?**

Yes, long cached conversations and long cached system prompts are the case it targets. Every Claude model keeps a separate prompt cache, so what one model cached is unavailable to another. Retry a refusal on a fallback model without the token, and the conversation gets written to that model's cache at the write price, which is higher than the read price. Send the fallback credit token from the refusal, and the portion the first model read from cache is charged at the read price. Fallback credit is a Messages API beta, enabled with `fallback-credit-2026-07-01` on both requests.